The MCP Tasks and Events Working Group counts reference implementations and documentation among its in-scope work for the Model Context Protocol (MCP). Reference implementations are SDK components that demonstrate server-initiated notifications and client-side callback handling. Documentation means the Tasks specification, together with specification sections that cover event-driven patterns and give migration guidance from polling-based approaches.